Mei builds front ends for a company that sells scheduling software to schools. She is embedding a ready-made panel for managing users into an admin page, and it isn't behaving as she expects. Next on her list is a similar panel for verifying a domain.

Both panels are WorkOS Widgets, and the WorkOS plugin in the Claude marketplace has a skill for them: `workos-widgets`. It is meant for use when the user is implementing, embedding, or debugging a WorkOS Widget. Its description names four widgets specifically:

- User Management
- User Profile
- Admin Portal SSO Connection
- Admin Portal Domain Verification

Mei's current bug is a debugging case for the User Management widget, and her next task is implementing the Admin Portal Domain Verification widget. Both fall within the skill's stated scope. The plugin's other skill, `workos`, handles questions about WorkOS docs URLs, terms, and dashboard fields.